Access, collaboration, branding and publishing features apply to these charts only as far as the user's plan includes them. The charts themselves are interactive and can be edited, and they are offered in place of screenshots or throwaway code. Both claims come from the Claude marketplace listing of the Flourish Connector, the plugin through which Claude creates visualizations in a user's Flourish account.